A skill or plugin that arrives from outside an organization may look useful while being built to quietly abuse the access it receives. Organizations on a Claude Enterprise plan can screen for that kind of malicious content before the file gets a chance to run. The screening is automatic and is triggered whenever someone uploads or edits a third-party skill or plugin. Anthropic calls this feature skill and plugin scanning.